**Where in Slack's settings do I log in to my connectors for Claude?**

Nowhere in Slack, which has no connector settings of its own. Connectors, which give Claude access to outside services, are set up and authenticated on claude.ai, including the ones you use with Claude Tag (Claude in Slack). Your own are listed at `https://claude.ai/customize/connectors/yours`. After you connect or reconnect one there, send Claude a new top-level direct message in Slack, because existing DM threads keep the connectors they started with. For a channel, an admin adds the connection.